# Briefing: the latency cookbook's sweep and its log files

**No sweep script.** The `desk_agent` package, the auto-claims eval behind the latency cookbook in anthropics/claude-cookbooks, contains no script that runs a full sweep across settings. The notebook's `run_task()` follows the same rules as the loop the authors ran, except that it ends a task at `TIME_LIMIT`, which their loop lacked.

**How the authors ran it.** In each round they ran every task once per setting, in shuffled order. Each batch's system prompt opened with a one-line session label, new every round, so batches did not share a cache; the label also set the batch's shuffled order. `run_task()` does not add it. Attempts they left out, such as those whose first call found the cache cold, are listed and counted in `results/README.md`.

**The files.**

- `results/sweep.jsonl` has one line per attempt that counts. It records the setting (`round`, the fields of the notebook's `Config`, and `caching`, always `"on"`), the task, token and seconds totals, and each model call's seconds, `call_first_token_secs` (thinking included), and output and thinking tokens.
- `results/baseline.jsonl` repeats the baseline without caching, with `caching` set to `"off"`, in the same fields.
- `results/examples.jsonl` holds three of the baseline's tasks in the shape `baseline_task()` returns.
- `results/race.jsonl` holds the final run behind "Putting it all together", under the same loop rules; `results/README.md` describes its extra fields.

**How time was measured.** Sweep seconds are the service's own timing of each request, minus any wait on a step that only the authors' test harness adds, plus a fixed 0.13 seconds per call for the network. Timings from your own client will differ by your network. The seconds in `race.jsonl` were timed by the authors' client and include the network.